**`budget_reached`: exit the loop, keep the session (Claude Managed Agents)**

`budget_reached` is the `stop_reason` that Claude Managed Agents treats as an exception among the loop exits. When it arrives on a `session.status_idle` event, the client breaks out of its event loop, just as it would for a terminal reason. The session itself, meaning that run of the hosted agent, has not ended, because `budget_reached` is not terminal. Work picks up again in only two ways: the budget is changed, or the budget is removed.